**What gets flagged in the setup cells of a Claude cookbook notebook?**

Anthropic's cookbook-audit skill, in the claude-cookbooks repository, names four setup anti-patterns. One is noisy pip install output left visible because `%%capture` was not used to suppress it. Another is running multiple separate pip install commands. A third is setting the key like this instead of using dotenv:

```python
os.environ["API_KEY"] = "your_key"
```

The habit the skill recommends in its place is:

```python
dotenv.load_dotenv()
```

The fourth is hardcoding model names throughout the notebook instead of using a `MODEL` constant, which the skill says to define at the top. Its preferred setup is clean, with grouped installs, dotenv and constants.